**Am I locked into the same model, prompt and tools once a Claude conversation has a compaction block?**

No. A later request can use another `system`, `tools`, or a model that supports on-demand compaction, and the Claude API still accepts the block. The risk is to kept thinking, the thinking blocks in turns after the block: on models with preserved thinking, the change can invalidate them. Two routes avoid that:

- To change `system` or `tools` themselves, compact the whole conversation first so that no turns are kept, then make the change on the next request.
- To add an instruction or change the available tools, leave `system` and `tools` alone and append the change to `messages`.

Compaction with preserved thinking is in beta, with header `compact-2026-09-04`.